**Is a JSON file on disk the only way to push organization policy to Claude Code? And would another method use different keys?**

The file is one of four delivery mechanisms for Claude Code managed settings, the policy an organization deploys to developers' machines:

1. Server-managed settings
2. MDM or OS-level policy
3. A `managed-settings.json` file
4. The Windows `HKCU` registry

All four carry the same policy keys as a `settings.json` file, so the settings reference applies whichever you choose. The exception is a small set of keys tied to particular sources, such as `policyHelper` and `forceLoginGatewayUrl`. Each key's entry in the settings reference has a Scope line stating which sources it is tied to.